Several staff at a logistics firm ask the help desk why a small circular gauge has turned up where they type messages to Claude. Tomás, who answers those tickets, wants to confirm that an organization setting was switched. The Claude Compliance API activity feed (`GET /v1/compliance/activities`) shows it. Inside a `ClaudeOrganizationSettingsUpdated` activity, the `updates` array lists changed settings, and the entry with type `member_usage_ring_enabled` covers the setting that shows members a usage ring in the message box.

```json
{"type": "member_usage_ring_enabled", "previous_value": null, "current_value": true}
```

Each value is a boolean or null. A null `previous_value` means the setting had not been set for the organization, and that unset state reads as off. Tomás can therefore report this entry as a move from off to on rather than from an unknown state.